Goran owns a solar installation business with three kinds of phone work. Existing customers call in for help, his sales staff call out to learn which leads are serious, and some calls involve several steps in a row. He wants to know whether automated voice agents are meant for only the first kind.

The page for the webinar "Voice and Intelligence: Building the Human Interface for Customer Experience" names a wider range. It says viewers will learn the use cases that Vapi and Claude are "uniquely suited for, from inbound support to outbound qualification and complex multi-step tasks." Those three correspond to Goran's incoming help calls, his outgoing lead screening and his longer calls.

The suitability claim is the webinar page's own. Goran can watch Nikhil Gupta of Vapi and Marius Buleandra of Anthropic cover these use cases on demand on claude.com.